DeleteEnvironment deletes an environment in Claude Managed Agents (beta) and returns HTTP status 204.

```
DELETE /v1/environments/{environment_id}
anthropic-beta: managed-agents-2026-04-01
```

The SDK equivalents are `client.beta.environments.delete` in Python and TypeScript and `client.Beta.Environments.Delete` in Go. It is a separate operation from ArchiveEnvironment, which makes an environment read-only instead of deleting it.